When HIPAA readiness is a requirement, each Claude Platform feature an application uses raises the question of eligibility. For responses whose claims are tied to exact passages in supplied documents, the answer is yes, with `/v1/messages` as the applicable endpoint. The feature in question is citations, part of the Messages API, and its HIPAA entry says Eligible. Its separate zero data retention entry is also Eligible, though restrictions apply to Covered Models in that case.